A sailing regatta's planning dashboard shows a status line for each calculation that Claude runs after looking up tides on the web. The Go developer builds that line from the printed output, and for some runs there is nothing to show.

Those runs came back encrypted. In the Anthropic Go SDK, a `CodeExecutionToolResultBlock` from the Claude API's code execution tool can have `b.Content.Type` set to `"encrypted_code_execution_result"`, and its stdout cannot be read. Two fields still describe the outcome: the exit code in `b.Content.ReturnCode` and the error stream in `b.Content.Stderr`. The status line should be built from them.

```go
case "encrypted_code_execution_result": // no readable stdout
    fmt.Println("encrypted output, exit:", b.Content.ReturnCode, "stderr:", b.Content.Stderr)
```

This block type can appear when another tool in the request lists code execution in its `AllowedCallers`, which `web_search_20260209` and later versions do by default.